An Etsy seller who wants to research keywords, tags or a niche from within Claude can add a marketplace plugin built for that job. By its listing's account, the seller can turn up phrases that suit a product, weigh estimated searches against competing listings on a single map, look at what top listings use, and keep the best finds in a personal keyword list. The plugin is called Keyword Research for Etsy.